**Choosing a thinking depth with a named level**

Four named levels, `"low"`, `"medium"`, `"high"` and `"max"`, were offered for setting how deeply Claude thinks when version 0.1.36 of the Python Claude Agent SDK came out. A developer selects a depth by passing one of these strings in the SDK's options object, `ClaudeAgentOptions`. The field that receives the string is called `effort`. The example below selects the `"max"` level.

```python
options = ClaudeAgentOptions(effort="max")
```